# Design note: telemetry from Claude Code under the Enterprise Admin Console

Claude Code in the terminal follows many fields found under **Organization settings > Desktop 3P** in the Enterprise Admin Console, across the **Connection**, **Capabilities**, **Connectors**, **Plugins**, **Telemetry & updates**, and **Appearance** pages. Telemetry depends on the last two.

**Export to a collector.** **OTLP endpoint** and the other OTLP fields on **Telemetry & updates** make Claude Code send OpenTelemetry data to the organization's collector. **Desktop telemetry export level** is on the same page but has no effect in the terminal, so a design for Claude Code can't depend on it.

**Attribution.** The switch that governs `enduser.id` lives on the **Appearance** page. With **End-user attribution** off, the data sent to the collector leaves that attribute out.

**Content length.** **Telemetry attribute length limit** sets the content length limit in Claude Code 2.1.339 and later, and earlier versions ignore it. The console's value replaces a limit set by the developer or the computer. The field also has a side effect: while it is set, prompts, `tool_parameters`, and tool errors have no length limit at all, even if the computer sets one. A collector should therefore not be planned on the assumption that this field shortens those three kinds of content.

**The two block switches.** These fields have separate effects:

| Field | Result in Claude Code |
| - | - |
| **Block essential telemetry** | No error reports are sent |
| **Block nonessential telemetry** | Automatic updates and `/feedback` are turned off |